A user may ask for brand discovery without having connected any platform at all. What that user should then receive from Claude is an account of the platforms the plugin supports, along with an explanation of how to connect them. This response to zero connected platforms is the first of three error-handling rules in the Brand Voice plugin's `discover-brand` skill.